# Commands, Skills and Agents in the Brand Voice Plugin

Tribe AI's Brand Voice plugin for Claude Cowork divides its work among three kinds of component, and each kind has its own directory.

**Commands** are the explicit entry points for a user, and they trigger the skill workflows. The `commands/` directory contains three files, one per slash command. `discover-brand.md` defines `/brand-voice:discover-brand`, `enforce-voice.md` defines `/brand-voice:enforce-voice`, and `generate-guidelines.md` defines `/brand-voice:generate-guidelines`.

**Skills** supply domain knowledge and orchestrate workflows. They activate automatically based on user intent. There are three of them under `skills/`: `discover-brand` orchestrates discovery, `brand-voice-enforcement` orchestrates enforcement, and `guideline-generation` orchestrates generation. Every one has a `SKILL.md` file and a `references/` folder.

**Agents** take on the heavy autonomous work, which covers searching platforms, analyzing documents, parsing transcripts, generating content and validating quality. The five files in `agents/` correspond to those five jobs:

| File | Job |
|---|---|
| `discover-brand.md` | Autonomous platform search |
| `document-analysis.md` | Brand document parsing |
| `conversation-analysis.md` | Sales call transcript analysis |
| `content-generation.md` | Brand-aligned content creation |
| `quality-assurance.md` | Compliance and open questions audit |

One name recurs in all three layers. `commands/discover-brand.md` defines the slash command a user types, `skills/discover-brand/` holds the skill that orchestrates discovery, and `agents/discover-brand.md` is the autonomous platform search agent. The directory tells a reader which of the three roles a given `discover-brand` item plays.